Mei has several helpers working in the background of her Claude Code session while she chats with Claude about a different bug. She wants to interrupt the reply on screen without losing the helpers, and at other times she wants to stop every helper at once. Her old habit was tapping the Escape key twice.

Claude Code 2.1.47 (February 18, 2026) separated these two actions. From that release, `ctrl+f` killed all background agents, replacing the double press of ESC. Pressing ESC cancelled the main thread, and background agents continued running. For Mei, ESC became the key for stopping the conversation in front of her and `ctrl+f` the key for ending the background work. The notes for version 2.1.49 (February 19, 2026) listed the Ctrl+F keybinding for killing background agents with a two-press confirmation.